**Reviewing a PR: it does `if r2.diagnostics: log(r2.diagnostics.cache_miss_reason.type)`. Is one guard enough?**

It needs a second one. `r2` here is a Claude API response to a request that passed an earlier response's `id` as `previous_message_id` for cache diagnostics, the feature that explains prompt cache misses. In the Python SDK, two separate values can be `None`, and they mean different things. A `None` `diagnostics` means no divergence was detected. A `None` `cache_miss_reason` means only that the comparison is still pending, so it's inconclusive.

```python
diagnostics = r2.diagnostics
if diagnostics is None:
    print("No divergence detected.")
elif diagnostics.cache_miss_reason is None:
    print("Comparison still pending.")
else:
    print(f"cache_miss_reason: {diagnostics.cache_miss_reason.type}")
```

Read `.type` only after both checks have passed.